**History entry says `workspace_id_required`. We mix SDK code, raw HTTP and the `ant` CLI. What do I set in each?**

That deny reason in the Workload Identity Federation authentication history means your federation rule is enabled for all workspaces or for more than one, and the exchange didn't name a workspace. Pick the `wrkspc_...` ID the token should be scoped to, then supply it per client:

- **Anthropic SDK:** set the `ANTHROPIC_WORKSPACE_ID` environment variable to that ID.
- **Raw request to `POST /v1/oauth/token`:** include the `workspace_id` field in the body.
- **`ant` CLI:** put `workspace_id` in a federation profile and set `ANTHROPIC_PROFILE` to the profile's name.

The HTTP response in this case is the generic `401 authentication_error`.